A real estate brokerage lets its agents draft listings in a vendor's writing tool that runs on Claude. The vendor asked the brokerage to apply to Anthropic, and the developer handling it must tell management what approval would change, and whether home sellers could then be given logins too.

When Anthropic approves a company that applied from a vendor's link in the Verification Portal, its requests through that vendor can get two things. One is a data retention exemption, under which Covered Models (the models that require data retention) run under the vendor's Legacy zero data retention. The other is Enterprise Frontier Safeguards (EFS, in beta), which the requests get only if the vendor supports EFS.

The sellers fall outside the approval. Through the vendor, it covers only the company's internal use, and the application asks the brokerage to confirm that.